After a user approves your app and the callback reaches your back end, the server needs the values that it created when the sign-in began. Checking the callback (Step 2), exchanging the code (Step 3) and validating the ID token (Step 4) use the saved `state`, `nonce` and code verifier. Keep them in the user's session, together with the `request_uri` that `auth.claude.com` returned. Every click triggers a new push. This is how a pushed authorization request fits into Sign in with Claude, a service in beta.